**I'm setting up the TRES Finance plugin for Claude Code and want to check my balances against DeBank. Will Claude ask me to paste my DeBank key into the conversation?**

No. The `tres-asset-balance-validation` skill tells Claude to read `DEBANK_API_KEY` from the plugin's user config, and it explicitly says not to ask the user to paste the key in chat. You store the key in the plugin settings. If the key is absent or empty, the skill has Claude stop and display this message:

> "DEBANK_API_KEY is not configured. Please add it via the plugin settings (obtain your key at https://cloud.debank.com)."

A DeBank API key is one of the skill's prerequisites, and a free key is available at cloud.debank.com.